Why might a Claude Managed Agents agent at version 5 still report version 5 after a successful update? The request left every stored value as it was. If the agent's `description` is already "Triages bug reports", this body sent to `POST /v1/agents/{id}` alters nothing:

```json
{"description": "Triages bug reports"}
```

Only an update that changes the agent appends a new immutable version to its history. A request like this one is a no-op update, and it returns the current version instead of incrementing it.